**Q: Is it true that a team at Anthropic had its agents report on their own mistakes every week?**

It is. "Building effective human-agent teams," an Anthropic article, describes an engineering leader at the company who brought in humans and agents to work through a new team's big backlog. Every week, he and his team asked the agents to compile a report that included "lessons & missteps." The purpose was to have the agents keep track of mistakes and avoid making them again. Over time, the leader was able to give his agents more and more complex code changes, and he spent less time guiding their day-to-day tasks.